After a move to `claude-sonnet-5-6`, a C# tool that tags real-estate listings began failing every call with HTTP 400. Its trick for getting tidy output had been to end the input with the opening characters of Claude's own reply, so that the model would continue from there.

That technique is called prefilling. In Anthropic's C# SDK it means placing a trailing `AssistantMessageParam` in the request's messages. Prefill is not supported on Fable 5/5.1/5.2, Mythos 5/5.1/5.2, Opus 4.6+, Sonnet 4.6+ and Claude Haiku 5.5, and such requests return a 400. `claude-sonnet-5-6` falls under Sonnet 4.6+, which explains the error.

The fix has two steps. The developer removes the trailing `AssistantMessageParam` from the input, then uses structured outputs, set through `OutputConfig.Format`, to control the shape of the listing tags.